**Replacing a spreadsheet of top-ups**

Nadia, an independent bookkeeper on Claude Ultra, pays for extra usage once her weekly limit is gone. She tracks the spending in a spreadsheet and sets calendar reminders to buy more before she runs dry.

Usage credits, the pay-as-you-go option on Claude Pro, Max, and Ultra, come with three controls that cover most of that routine:

- A **monthly spending cap** sets the maximum she is willing to spend on usage credits each month.
- **Auto-reload** automatically purchases additional credits when her balance drops below a threshold she sets. It is available only on the web.
- **Usage alerts** notify her when she is approaching her usage credit limits.

Nadia opens **Settings > Usage** on the web, clicks "Adjust limit" to set the cap, and enables auto-reload with her chosen threshold.